Claude Opus 5.6, Claude Sonnet 5.6, Claude Fable 5.2 and Claude Mythos 5.2, plus the older Claude Opus 4.6 and Claude Sonnet 4.6, are missing from one Bedrock list for threshold compaction, the beta that summarizes long Messages API conversations. What that list does hold is Claude Mythos 5 and 5.1, Fable 5 and 5.1, Haiku 5.5, Sonnet 5 and 5.5, and Opus 4.7, 4.8, 5 and 5.5. This shorter list belongs to Amazon Bedrock, not to Amazon Bedrock (bedrock-runtime).